**Glossary: terms that appear in the availability listing of the Claude Messages API**

**Messages API.** The Claude Platform API for prompting a model directly. It differs from Claude Managed Agents, a pre-built, configurable agent harness that runs in managed infrastructure.

**Available.** The only support status that the Messages API has. It is paired with "All models", which means that every Claude model can be called through this API. No second row marks some models as unsupported.

**Amazon Bedrock.** One of three AWS platforms that offer the Messages API for all models.

**Amazon Bedrock (bedrock-runtime).** A platform entry of its own, not a second label for the previous one. It too carries the Messages API for all models.

**Claude Platform on AWS.** The third AWS entry, distinct from both Bedrock entries and with the same all-models availability.

**Anthropic managed, Google managed.** The two forms of Claude Models on Google Cloud. The qualifier appears in parentheses after the product name, as in Claude Models on Google Cloud (Google managed). The Messages API is listed as available for all models in either form.

**Zero data retention (ZDR).** A data handling term for which the Messages API is eligible. What qualifies is described as standard API calls for generating Claude responses. The eligibility has a condition, given in the next entry.

**Covered Models.** The models to which restrictions on ZDR eligibility apply. Because of them, "all models" holds for availability but should not be carried over unchanged to ZDR: any model can be called through the Messages API, while ZDR eligibility is restricted for Covered Models.